A product manager for a podcast-notes app approves twenty-five dollars per agent run. The engineer writes `.amount("25")` in the Rust code, and a reviewer stops on that line to ask what unit the number is in.

For a Claude Managed Agents session budget (beta), the amount is counted in cents and passed as a string. With `BetaCurrency::Usd`, `"25"` therefore means twenty-five cents. The approved $25.00 is written as `"2500"`, and by the same rule `"500"` is $5.

```rust
use anthropic::types::beta::{BetaCurrency, BetaMonetaryAmount};

// In cents, so $25.00.
let cap = BetaMonetaryAmount::builder().amount("2500").currency(BetaCurrency::Usd).build();
```

In the Rust SDK, the engineer applies this value by chaining `.budget(BetaManagedAgentsBudget::limit(cap))` onto the `SessionCreateParams` before creating the session. `BetaManagedAgentsBudget` is imported from `anthropic::types::beta::sessions`.